**Planning a long trip around leave and holidays**

Aoife, a support team lead, wants three weeks away in spring. She needs to know how much leave remains, what the rules allow, which days are already booked, and where holidays fall. Her company handles employment, including time off, through Remote.

The Remote MCP connector, which links AI tools to Remote's employment infrastructure, lists seven time off and calendar tools in the Claude marketplace on claude.com:

```
get_employee_time_balance
get_timeoff_leave_policies_summary
list_employee_timeoffs
get_employee_timeoff
list_paid_timeoff_days
list_employee_holidays
get_work_calendar
```

Their names map onto Aoife's questions. The balance tool fits how much is left, the leave policies summary fits the rules, and `list_employee_timeoffs`, `get_employee_timeoff` and `list_paid_timeoff_days` concern time off itself. For holidays and working days there are `list_employee_holidays` and `get_work_calendar`. The listing's "Add to Claude" option adds the connector to Claude.